**Q: I can only find EFS terms in the portal. Where do I accept the ones for Enterprise Data Controls?**

You've already found them. On Claude Platform, Enterprise Data Controls has no terms of its own: one set covers both it and Enterprise Frontier Safeguards (EFS), which is in beta. Whichever of the two you plan to use, you accept that set in the Verification Portal, and you confirm the program requirements as part of doing so. Those requirements can take time to meet, so prepare early. Your company can't undo the acceptance itself, so first learn what getting access changes for the organizations that you linked. Afterward, **Configure** on the Claude Console's **Programs** page tells you that you have access.